Users of a meeting-notes tool complain that long summaries sometimes stop abruptly, and they can't tell whether anything is missing. The developer had thought of testing whether the text ends in a full stop.

No such guess is needed with the Claude Messages API. The `stop_reason` field says why generation ended, and two values mean the text was cut off: `max_tokens`, when the response reached the request's token limit, and `model_context_window_exceeded`, when it filled the model's context window. Claude 4.5 and later models can return the second value; earlier models need the `model-context-window-exceeded-2025-08-26` beta header. Appending a notice tells the reader that the output is incomplete. In Python:

```python
def handle_truncated_response(response):
    text = next((block.text for block in response.content if block.type == "text"), "")
    if response.stop_reason in ["max_tokens", "model_context_window_exceeded"]:
        if response.stop_reason == "max_tokens":
            note = "[Response truncated due to max_tokens limit]"
        else:
            note = "[Response truncated due to context window limit]"
        return f"{text}\n\n{note}"
    return text
```

The alternative is to continue generating from where the response left off.